A game studio keeps some keys in Azure, some in AWS, and some in Google Cloud. It writes character dialogue through Claude Models on Google Cloud (Anthropic managed), and its staff use Claude Enterprise. A developer needs to know which key store can hold the studio's own key for each product.

The feature is customer-managed encryption keys (CMEK), where Anthropic encrypts certain data at rest with a key the customer creates. The pairings are:

- AWS KMS: Claude Platform and Claude Enterprise.
- Azure Key Vault: Claude Platform and Claude Enterprise.
- Google Cloud KMS: Claude Platform, Claude Enterprise, and Claude Models on Google Cloud (Anthropic managed).

For the dialogue pipeline, the studio therefore uses a Google Cloud KMS key. For Claude Enterprise, any of the three services works, so the studio can choose the one it prefers.